**Why did Cursor build its own benchmark when public ones already exist?**

Nate Schmidt's team at Cursor noticed over time that public benchmark scores and the way real developers received models had stopped lining up. Their response was CursorBench, Cursor's internal benchmark for evaluating models on tasks that simulate real developer work. It was built to capture the messy, underspecified ways engineers actually prompt their models. Cursor runs all models through it, according to Anthropic's July 17, 2026 customer story about Cursor and Claude Fable 5.